**Is there just one time limit to configure in `@anthropic-ai/sdk`?**

*I'm writing our config schema and gave it a single "Claude timeout" field. Is that enough?*

You probably want two fields. The Anthropic TypeScript SDK has `timeout`, which caps how long each attempt of a request can take and defaults to 10 minutes. It also has `streamIdleTimeout`, which fails a stream that has already started once no data has arrived for that long. Its default is 5 minutes, and `null` removes that limit. Both take milliseconds, and both can be set on the client or on an individual request.

```typescript
import Anthropic from "@anthropic-ai/sdk";

const client = new Anthropic({
  timeout: 90 * 1000, // per attempt
  streamIdleTimeout: 2 * 60 * 1000 // silence allowed mid-stream
});
```

On Node.js, `fetch` adds its own 5-minute limit, which matters when you raise the idle limit.